A sports-analytics app answers coaches' questions by having Claude query match statistics over several tool calls. Its developer already uses prompt caching on the Claude API and is about to write separate handling so that Claude's reasoning gets cached too.

In a tool loop, thinking blocks are cached along with the tool results that come after them. In this exchange, the first `thinking` block is cached with the `tool_result` that follows it:

```text
User:      Who led the league in assists?
Assistant: [thinking] [tool_use: get_stats]
User:      [tool_result: assists table]
Assistant: [thinking] [text: answer]
```

The app sends the assistant message back unchanged, with its thinking blocks in their original order, and then the tool result. It should also hold the `thinking` setting steady until the turn finishes. Changing it between a tool call and its result makes cached messages miss, and the API serves that request with thinking off, without an error.